`source_type` is a field on the RBAC Group object that the Claude API returns from its beta Create RBAC Group endpoint, `POST /v1/organizations/rbac_groups`, which is open to Claude Enterprise organizations only. For a group created through the API, the source type is `"direct"`. The request body does not set it, since the body takes just `name`. In the response it appears this way:

```json
"source_type": "direct"
```